# Design Note: Claude Desktop Keys With Their Own Delivery Rules

Most managed settings for Claude Code in Claude Desktop can go in the organization's managed settings file or be pushed remotely from the admin console, and either way they outrank project and user settings. A rollout plan should single out the keys that depart from this pattern, along with a related MCP key.

**`sshHostCommands`.** This key gives users SSH connections whose host is produced by a command, next to the connections they made themselves. Desktop takes it from the managed settings file or MDM (device management) policy on the computer, and a copy in server-managed settings is ignored. Users must be signed in with a Claude account and run v3.6556.0 or later on macOS or Linux, or v4.16336.0 or later on Windows, where Desktop must also connect through the OpenSSH client.

**`managedMcpServers`.** For Claude Desktop on 3P, this key pushes MCP (Model Context Protocol) servers to all users. Every entry sets a transport, one of `"http"`, `"sse"` or `"stdio"`, plus connection details, and may add a `toolPolicy` map restricting that server's tools. Delivery goes through Desktop's device management policy or the `desktop` block of a Claude apps gateway policy; the gateway route needs Claude Code v2.1.232 or later on the gateway server. Claude Code has a setting with the same name, and its fields differ, so entries should not be copied between the two.

**`desktopMcpServersListScope`.** This one concerns servers that users add to the desktop app on their own. It chooses where the managed `allowedMcpServers` and `deniedMcpServers` lists apply to them, on Claude Desktop v6.28899.2 or later.